During a trial period, a university research computing group shut off all plugin catalogs in Claude Code with an empty allowlist, `"strictKnownMarketplaces": []`. The administrator, Noor, has since allowed Anthropic's official marketplace, yet machines from the trial still don't have it.

Claude Code remembers the block. When a machine runs under any policy that blocks the official marketplace, the `[]` lockdown included, Claude Code records the blocked attempt and doesn't retry after the policy changes. Such a machine registers it again in only three ways: an `extraKnownMarketplaces` entry, an `enabledPlugins` entry for one of its plugins, or a manual `/plugin marketplace add`.

To repair every machine at once, Noor puts the first option in managed settings:

```json
{
  "extraKnownMarketplaces": {
    "claude-plugins-official": {
      "source": { "source": "github", "repo": "anthropics/claude-plugins-official" }
    }
  }
}
```